**Pre-launch checklist for a chat app that uses threshold compaction**

Run through these items before releasing a long-running chat product that uses the Claude Messages API's threshold compaction (beta, header `compact-2026-01-12`). The feature condenses older turns into a summary, returned in a `compaction` content block, when input tokens reach a threshold.

1. **The interface hides `compaction` blocks.** Confidential values can end up in a summary, even one whose prompt said to omit them. Render the other content blocks and never display the summary to end users.

2. **Custom `instructions` restate the confidentiality guidance.** On Claude Opus 5.6 and Claude Sonnet 5.6, the default summarization prompt does three things: it tells Claude to omit values that the system prompt or system messages say not to reveal, it says to retain the rule guarding each such value, and it permits the summary to include what the user shared. Setting `instructions` removes that default, so write all three into your own prompt.

3. **Thinking-only details have been considered.** Under custom `instructions`, these models build the summary from the visible conversation only: Claude Fable 5.2 and 5.1, Claude Mythos 5.2 and 5.1, Claude Opus 5.6 and 5.5, Claude Sonnet 5.6 and 5.5, and Claude Haiku 5.5. A detail that exists only in an earlier thinking block is lost from the summary. If the app depends on such details, stay with the default prompt.

4. **Pause detection looks at content.** This applies if `pause_after_compaction` is `true`, which stops the API after the summary step. The test should be the presence of a `compaction` block. A summary that safeguards block comes back with the stop reason `refusal`, so a comparison against the `compaction` stop reason misses it.